# Handover note: looking after our Claude Managed Agents sessions

Welcome to the rotation. We use the Python SDK, and Claude Managed Agents is in beta, so the calls live under `client.beta.sessions`. These four cover daily work:

```python
retrieved = client.beta.sessions.retrieve(session.id)
print(retrieved.status)

page = client.beta.sessions.list(limit=20, agent_id=agent.id)

client.beta.sessions.archive(session.id)  # keeps history
client.beta.sessions.delete(session.id)   # permanent
```

Check `.status` before either of the last two, since neither works on a `running` session.

Our sessions often have workflow runs, and a run can be open while the status says `idle`. Archiving or deleting at that point may fail with a 400 error or may go through. If an archive goes through, it ends the run. If a delete goes through, you will not see a `workflow_run` event announcing that the runs ended. My habit is to send a `user.message` asking the agent to stop its runs, or to wait until all of them finish, and then act once the session is `idle`.

People worry that deleting a session will break the next one. It won't: agents, environments, skills, vaults and memory stores exist independently, and files uploaded through the Files API stay too.

What you can lose is the session's own output, which is deleted permanently with its filesystem. Download it first. Look at the session's file list before downloading, because something written at the end of the final turn may take a few seconds after `idle` to show up there.